With `inference.provider` set to `gateway`, a self-hosted Claude Managed Agents server refuses a model unless it has been told which ID the model gateway expects for it. Each model that agents can name needs its own line, with the agent's model ID on the left and the gateway's ID in quotes on the right:

```yaml
claude-opus-5-6: "us.anthropic.claude-opus-5-6"
```

Lines like this one go under `inference.gateway.model_map` in the server's settings file.